A part-time evening student comes back from winter break with a different course load and a shorter window for studying on weeknights. He types "new semester" to Claude and wonders whether there is a specific tool for that moment.

In the law-student plugin from Anthropic's claude-for-legal repository, that phrase is one of the listed triggers for the `customize` skill. Its description says to use it when the user says "change my [thing]", "add a class", "update my profile", "new semester", or "customize". The skill can adjust six kinds of things: current classes, learning style, outline preferences, bar prep subjects, seed materials (such as prior outlines and old exams), and study session cadence. His new courses fall under current classes and his shorter evenings under session cadence, and he can also start the skill directly with `/law-student:customize`.